**Q: Does Claude check skills that people upload for anything malicious? We're on Team and thinking about Enterprise.**

That check is skill scanning, a feature of the Claude Enterprise plan. When **Skill and plugin security scanning** is on, Claude checks each third-party skill and plugin that your users upload or edit for malicious content before it can run. Edits count as well as first uploads. Not every Enterprise organization can use it, though. Scanning isn't available for organizations that use customer-managed encryption keys (CMEK), zero data retention (ZDR), or HIPAA configurations.